**Share with organization and Share with groups toggles in Claude**

Share with organization and Share with groups are sharing toggles for skills in Claude Team and Enterprise organizations. A skill is a package of specialized knowledge and workflows for Claude. Both toggles are off by default. An owner must navigate to Organization settings > Skills and enable at least one of the sharing toggles before the "Share" button appears on a skill.